"HIPAA enabled for chat only" is a state that a Claude organization might be in instead of having the unified HIPAA configuration, the Claude Enterprise setting that includes chat, Claude Code, and Cowork. In the chat-only state, no HIPAA configuration is applied to Claude Code, and none is applied to Cowork. It also differs from the earlier HIPAA configuration, which is for local sessions of those two products.